An engineer is writing a client library for a chain of veterinary clinics whose front desks share phone lines. While coding the basic list, create, read, update and delete functions, she notices that the ID in the path has two different names.

Both names appear in the Zoom Phone API inventory kept by the partner-built Zoom plugin (anthropics/knowledge-work-plugins). The shared line group operations are:

```
GET    /phone/shared_line_groups                       listSharedLineGroups
POST   /phone/shared_line_groups                       createASharedLineGroup
GET    /phone/shared_line_groups/{sharedLineGroupId}   getASharedLineGroup
PATCH  /phone/shared_line_groups/{slgId}               updateASharedLineGroup
DELETE /phone/shared_line_groups/{slgId}               deleteASharedLineGroup
```

Listing and creating need no ID. Reading one group uses a path parameter named `sharedLineGroupId`, whereas updating and deleting use one named `slgId`. The methods and paths in this inventory are generated from the official Zoom API Hub `paths` object, so she follows the name shown for each operation.